**Q: Curious how the bookkeeping works here. When Claude calls a remote MCP server through `mcp_servers`, what does Anthropic keep, and under which policy?**

Anthropic's standard data retention policy governs it. The `mcp_servers` parameter belongs to the MCP connector, a beta feature that lets a Messages API request reach remote Model Context Protocol (MCP) servers without a separate MCP client. Everything exchanged with those servers is retained under the standard policy, and that includes two things people tend to overlook: the tool definitions and the results of executing those tools.

Zero data retention (ZDR) arrangements do not cover the MCP connector, and the feature is marked as not eligible for ZDR. An organization that has ZDR in place should still expect its connector traffic to follow standard retention.